A grant-finder service for nonprofits resumes an interrupted web search once and then emails the result. Occasionally the email is still incomplete.

One continuation is not always enough. The Claude API might pause its server-side tool loop with `stop_reason: "pause_turn"`, and a continued turn can pause again. The service should check `stop_reason` on every response and continue until another value arrives, with a cap on continuations like any retry loop. In Python, with an arbitrary cap chosen by the developer:

```python
client = anthropic.Anthropic()
tools = [{"type": "web_search_20250305", "name": "web_search", "max_uses": 10}]
messages = [{"role": "user", "content": "Search for open grants for youth music programs"}]

for attempt in range(5):
    response = client.messages.create(
        model="claude-opus-5-6",
        max_tokens=4096,
        messages=messages,
        tools=tools,
    )
    messages.append({"role": "assistant", "content": response.content})
    if response.stop_reason != "pause_turn":
        break
```

If the loop ends while still paused, the service knows the answer is unfinished.